Visualizations in a Claude Code productivity report are requested as Mermaid diagrams, and Claude is also told to point to specific Linear ticket IDs wherever they are relevant. Both directions come after the list of seven requested report parts, at the very end of the text passed to `claude -p`. They are the final line of the Claude Code ROI report generation prompt, kept in report-generation-prompt.md in anthropics/claude-code-monitoring-guide.